**`ExtendedKeyUsage` and SAN on an MCP tunnel server certificate**

`ExtendedKeyUsage` is optional on the server certificate of an MCP tunnel (Claude Platform, research preview). Once the extension is there, it must include `serverAuth`. The Subject Alternative Name (SAN) is not optional: it has to include a DNS name matching `<route>.<tunnel-domain>`, meaning the route's subdomain followed by the tunnel's base domain. A wildcard `*.<tunnel-domain>` covers all routes. These rules apply to certificates issued through your own PKI.